A list of tags or IDs modeled in PHP as `string[]` or `int[]` reaches Claude structured outputs with no rule for its elements, because the Claude PHP SDK emits just `{"type":"array"}` for arrays of scalars. Element structure appears in the schema only if each entry is itself a model class implementing `StructuredOutputModel`. You name that class in a `/** @var MyModel[] */` docblock or with the attribute `#[Constrained(itemClass: MyModel::class)]`, and the SDK then adds an `items` schema to the array.